**The life of one memory, from creation to archive folder**

A memory in a Claude Managed Agents memory store (public beta, `agent-memory-2026-07-22`) is one text file that agents can read in later sessions. Following a single memory through three Python SDK writes shows how the calls depend on each other.

It begins with `create`, which takes the store ID, a path and the text:

```python
mem = client.beta.memory_stores.memories.create(
    store.id,
    path="/preferences/formatting.md",
    content="Always use tabs, not spaces.",
)
```

Had that path been taken, the result would be a `409`. On success the call hands back the memory object, and `mem.id` becomes the first argument of every later update. Credentials, API keys and tokens never belong in `content`, because memories are returned verbatim into future sessions.

Later the preference proves wrong. Another writer might be editing the same memory, so the correction reads first and sends the hash of what it read:

```python
mem = client.beta.memory_stores.memories.retrieve(mem.id, memory_store_id=store.id)
client.beta.memory_stores.memories.update(
    mem.id,
    memory_store_id=store.id,
    content="CORRECTED: Always use 2-space indentation.",
    precondition={"type": "content_sha256", "content_sha256": mem.content_sha256},
)
```

Should the hash have stopped matching, the API responds `409` with `memory_precondition_failed_error` instead of overwriting the other writer's work.

At the end of the quarter the memory is filed away. Moving it is again an update, this time with a `path` and no `content`:

```python
client.beta.memory_stores.memories.update(
    mem.id,
    memory_store_id=store.id,
    path="/archive/2026_q1_formatting.md",
)
```

The move succeeds only onto a free path. An occupied destination yields `409 memory_path_conflict_error`.